**Q: I work without a mouse. How do I get inside a live artifact in Cowork using only the keyboard, and how do I get back out?**

Press Tab until you reach the artifact, then press Enter to go in. When you're finished, either F6 or Esc brings you back.

Claude Desktop v18.19841.1 (2026-12-01) added this keyboard access for live artifacts in Cowork. In third-party deployments, where Claude Desktop is deployed with a third-party provider, the release extended it to designs and slide decks, which use the same keys: Tab to reach, Enter to go in, and F6 or Esc to return.